A sports-news site generates match summaries with Claude. After the developer switched the model from Claude Opus 4.8 to Claude Opus 5 (`claude-opus-5`), requests began failing with a 400 error. They set effort, the control that steers the model, to `xhigh`, and they also include this setting:

```
thinking: {"type": "disabled"}
```

That combination is the cause. On Claude Opus 5, disabling thinking is allowed only at effort `high` or below. Sending `thinking: {"type": "disabled"}` with effort `xhigh` or `max` returns a 400 error, which is a breaking change from Claude Opus 4.8.

The developer has two fixes. To keep thinking off, lower effort to `high`, `medium`, or `low`. To keep `xhigh` or `max`, remove the disabling setting, since thinking is on by default in Claude Opus 5.